**Blank answers and questions that never finish**

Testers tell Henrik that his research bot sometimes prints half a sentence or nothing, and once kept calling tools without ever answering. The bot is a Model Context Protocol (MCP) client that calls Claude, and it lacks two safeguards from the TypeScript "Build an MCP client" tutorial.

The first is checking `stop_reason`, the field that says why Claude stopped. `max_tokens` means the reply was cut off, and `refusal` means Claude declined to answer. Unchecked, either could be mistaken for a complete reply or look like an empty answer. `tool_use` means Claude wants tools run.

The second is a cap on the tool loop, so a query that never settles still returns:

```typescript
if (turn === MAX_TOOL_TURNS) {
  finalText.push(`[Stopped after ${MAX_TOOL_TURNS} tool-use turns]`);
  break;
}
```

`turn` counts the rounds, and `finalText` collects the output shown to the user.